**My manager wants to know how much speed extra spending buys on our Claude API workload. How does a measured latency search answer that?**

It reports two results side by side. Both come from the eligible configurations: model, effort and thinking settings, with their changes, that clear the quality bar, hold any limit on the second wait and stay within the cost limit per task. The first result is the fastest on the chosen wait among those costing no more per task than the baseline, your current setup. It shows what the changes give with no money added. The second is the fastest among all eligible configurations. The gap between them is your manager's answer. Recommend one, say what would change the choice, and leave the decision to the user.